An in-house lawyer at a robotics company receives a consulting agreement with a sentence about inventions that could mean the company owns them or the consultant keeps them. She wants to know whether an AI review would quietly pick one reading for her.

The `/ip-clause-review` skill in the ip-legal plugin of Anthropic's claude-for-legal repository instructs Claude not to pick. When a clause could be read to allocate intellectual property either way, Claude is told to flag it for attorney review and surface the factors cutting both ways. The same rule applies when it is unclear whether the drafter's chosen words achieve the stated intent. The skill's wording is direct: "Do not silently decide a subjective allocation question." She would start the review like this:

```
/ip-legal:ip-clause-review ~/Documents/vendor-sow.pdf
```

She would substitute her own file path, and the ownership call would remain with her.